During a live demo, Kenji, a solutions consultant, sends a question to his hosted agent from the terminal. He wants the audience to watch the web searches happen one after another, but curl holds the output back and the screen looks stalled.

His agent runs behind the FastAPI server from the Claude Cookbook notebook "Hosting your agent", which hosts a research agent written with the Python Claude Agent SDK. That server answers `POST /sessions/{session_id}/messages` with a `text/event-stream`, a sequence of events carrying SDK messages. Adding curl's `-N` flag disables curl's buffering, so each event is printed as it arrives:

```bash
curl -N -s -X POST http://localhost:8000/sessions/demo-1/messages \
-H 'Content-Type: application/json' \
-d '{"prompt":"What are the three most interesting AI agent trends right now?"}'
```

With `-N` in place, he sees the `init` message, the `WebSearch` tool calls, the answer text and the final result message appear in turn.